An operations lead at a design agency is asked to sign off on a new add-on that the marketing team wants to use with Claude. Before she agrees, she wants to know whether anyone has confirmed who is behind it.

The add-on is Google Analytics by Markifact, and its page in the Claude marketplace shows a developer tier of Verified. The marketplace explains the label in one sentence: "Verified plugins come from developers whose identity Anthropic has verified." The page names Markifact as the maker. What the label tells her is therefore specific: Anthropic has verified the developer's identity. To check this herself, she can open the listing and read the developer tier line, which sits beside the maker's name and the categories and offers a "Learn more" prompt.